**Reviewing a pull request: it switches our Claude API agent to hour-long caching by editing one line, the request-level `cache_control`. The marker on the system prompt is untouched. Approve?**

Ask for a second edit. Explicit markers and the top-level field each default to a 5-minute TTL, so the untouched system marker stays at 5 minutes while the automatic entry for the conversation tail becomes 1 hour. That puts a 1-hour entry after a 5-minute one, which breaks the rule that longer TTLs must come first in the prompt. An agent loop that wants the 1-hour TTL sets it in both places:

```json
"system": [
  {"type": "text", "text": "<static prefix>",
   "cache_control": {"type": "ephemeral", "ttl": "1h"}}
],
"cache_control": {"type": "ephemeral", "ttl": "1h"}
```